**How much control do admins get over Claude Enterprise in-app surveys, and what does a survey look like to the person answering it?**

Admins control both the content and the delivery. They can customize or remove questions, and they choose who receives a survey, when it runs, and where it appears. For members, the survey shows up as a short card after a reply, inside the tool they are already working in. In-app surveys, which Anthropic announced as generally available for Claude Enterprise on October 28, 2026, exist to capture members' feedback on their work with Claude, and the default questions focus on the value of that work.